No setting is needed to make a capable self-hosted Claude Managed Agents server offer risk detection, its review of agent sessions for risky acts: the offer is on whenever the server can run it. Forcing it on explicitly adds startup conditions. With an explicit `true`, the server won't start if it's configured for several tenants, if its `mail` section has `mail.username` without the password or the reverse, or if `retention_age` is below `672h`. A value of `false` switches the feature off. The key is `risk_detection.serve` (`CMA_RISK_DETECTION__SERVE`).